**Q: I'm writing C++ listeners for Zoom's Windows Meeting SDK, and there are a lot of callbacks I have to override. Does each one need real logic, or are there different ways to handle them?**

They all need an implementation, but the amount of code can vary. The virtual method implementation guide in the partner-built Zoom plugin (in Anthropic's `anthropics/knowledge-work-plugins` repository) describes three patterns. The first is the minimal implementation, an empty stub for a callback whose functionality you don't need. The second is the logging implementation, which prints a line when the callback fires and is recommended for debugging. The third is the full implementation, meant for important callbacks such as `onMeetingStatusChanged`, where the code inspects the arguments and triggers your own logic.